The Tineo app is available on iOS, Android, MacOS, Windows and the web, according to Tineo's listing in the Claude marketplace. Tineo is a travel-planning service that organizes trips into shared itineraries and can be connected to Claude as a plugin. Its website, where more can be learned about the service, is https://tineo.ai.